Mads Lunau Liechti, co-founder of Parahelp, was quoted in "The Claude Code guide for startups" (August 20, 2026) under the principle "Everyone ships." He said: "Not only were engineers shipping much more, but non-technical people (like me) were also suddenly shipping UI changes and other product improvements." UI stands for user interface, and the remark covers two groups at Parahelp, its engineers and its non-technical staff.